**We encrypt uploads with our team's own KMS key by habit. Fine to do that for review responses in the Enterprise Frontier Safeguards bucket?**

No. Anthropic cannot read a response encrypted under another KMS key. Write each response under `review-responses/` and let the bucket's default encryption apply, which uses the key that the Enterprise Frontier Safeguards (EFS) CloudFormation template created.

The person uploading needs these grants in their own IAM policy, on top of the ones for reading transcripts and review files: `s3:PutObject` on `review-responses/*`, plus `kms:GenerateDataKey` and `kms:Decrypt` on the bucket's key.